**Decision guide: which Zoom SCIM2 call acts on a user?**

The Zoom SCIM2 API offers six user operations, as listed in the SCIM2 reference of the Zoom Plugin for Claude in Anthropic's knowledge-work-plugins repository. The choice depends first on whether the task concerns the collection of users or one user with a known ID.

**Working with the collection, at `/scim2/Users`**

- To see the users, send GET. The operation ID is `userSCIM2List`.
- To add a user, send POST. The operation ID is `userScim2Create`.

**Working with one user, at `/scim2/Users/{userId}`**

- To read the user, send GET (`userSCIM2Get`).
- To change the user, send PUT (`userSCIM2Update`).
- To deactivate the user, send PATCH (`userADSCIM2Deactivate`).
- To delete the user, send DELETE (`userSCIM2Delete`).

Deactivating and deleting are separate operations with separate methods and IDs.

**If the code is adapted from a group update**

Check the HTTP method, because the two resources do not share one. Groups are updated with `PATCH /scim2/Groups/{groupId}`, and users are updated with `PUT /scim2/Users/{userId}`. Carrying PATCH over to the user path selects the deactivate operation instead of the update.

**Once the operation is chosen**

Find its scopes. According to the Zoom Plugin's reference, scope names are set per operation and are frequently granular, and the exact ones should be checked on the Zoom API Hub page for that operation before implementation begins.